Paybooc Shopping Rewards, offered through the Paybooc plugin for Claude, can be combined with other price reductions. The plugin's marketplace listing says that the rewards stack with store discounts, coupons and card discounts for extra savings. It also attaches a condition: eligibility for the rewards and their payout follow partner terms.